**Q: Once a Claude Code session is in auto mode, it's locked into auto for good, right? Even when I resume it weeks later?**

Not quite. A session that ended in the `auto` permission mode comes back in `auto` on a terminal resume only when your account still meets the auto mode requirements. Having been in `auto` earlier isn't enough on its own.

"Terminal resume" here means `claude --continue`, `claude --resume <session-id>`, or `claude --resume <name>` with a name matching one session, all without `-p`. Other routes don't restore a stored `auto` mode: the session picker at launch uses the mode a new session would get from the same command line, and `claude -p` uses the mode a new `-p` run would get.